**I'm using the SDK's thread helper and my turn is sitting paused. I figured I need to dig the token out of the response and pass it back. Which argument takes it?**

You don't have to pass it. With Resumable Messages, the beta Claude API feature (header `resumption-2026-10-08`) that continues a paused turn using a resumption token, the SDK's thread helper sends that token on your behalf.

Your part is to trigger the resume, and there are two ways to do it:

1. Create a new tool runner on the same thread.
2. Send a request on the thread that contains no messages.

Either way, the helper supplies the token. If the SDK's automatic resuming is in use, the thread helper resumes the turn without either step.